**Intuit Credit Karma in the Claude marketplace: questions and answers**

*What kind of product is it, and where is it listed?*
Intuit Credit Karma is a plugin that can be added to Claude. Its listing appears in the Claude marketplace at claude.com/marketplace/plugins/intuit-credit-karma.

*How does the listing describe the plugin?*
The tagline under the name reads "Credit score factors & insights", and the description says that Credit Karma helps users understand their credit health.

*How many tools does the listing name?*
It names one. Under the heading "Tools", the Intuit Credit Karma listing has a single entry:

```
get_credit_factors
```

*Which credit score factors does the plugin cover?*
The listing promises a breakdown of the key factors that affect a user's credit score. In its words, these include "payment history, credit utilization, credit age, credit mix, new credit inquiries, and total accounts". That makes six named factors, introduced with the word "including".

*Are credit age and credit mix separate items?*
Yes, the listing gives them as two distinct factors. New credit inquiries and total accounts also appear separately, as the last two of the six, while payment history and credit utilization come first.